**Looking at files on a distant machine without a second terminal**

A data engineer runs Claude Code sessions in Claude Desktop against a server over SSH. Whenever she wants to read a pipeline script on that server, she opens a separate terminal, hunts for the file and prints it to the screen.

The Files panel removes that detour. Claude Desktop v1.12603.1 (2026-06-11) added it to remote and SSH Code sessions. In the panel she can search the session's files and open any result in the file viewer, all inside the app.

The same release put a Show in Files button in the file viewer. When a script is already open in the viewer, she can use that button to show it in the Files panel. Both additions call for v1.12603.1 or a later version of Claude Desktop.